**`.claude-button` color variables for the light version**

`.claude-button` is the base CSS rule of the sign-in and Linked billing button in Claude Platform OAuth (beta). The four variables it declares produce the light button:

```css
.claude-button {
  --claude-button-fill: #FFFFFF;
  --claude-button-fill-hover: #F5F4ED;
  --claude-button-text: #141413;
  --claude-button-border: #87867F;
}
```

In order, they hold the background, the background on hover, the text color and the border color. The excerpt shows only the variables; the full rule also sets layout and font. These colors are fixed parts of the design and aren't for a developer to change.